**Q: Am I right that a null email or name in `anthropic_effective_spend_limits` doesn't prove the user's account was deleted?**

You are. In the Anthropic Terraform provider's `anthropic_effective_spend_limits` data source, the `items.actor.user_actor` attribute has a separate Boolean, `deleted`, which is true only when the underlying account has been deleted. The other two fields go null in more cases than that. `email_address` is null when the account is unavailable or has been deleted. `name`, the user's current display name, is null when the account is unavailable, has been deleted, or has no name set. To detect deletion, check `deleted` and not the null values.